**Q: So I tagged Claude on an issue, it wrote the fix, and then it just handed me a link instead of opening a pull request. Did something break?**

A: Nothing broke. The Claude Code GitHub Action (anthropics/claude-code-action) doesn't create pull requests by default. Claude pushes its commits to a branch and gives you a link to a pre-filled PR submission page, where you open the PR yourself.

The action's FAQ gives two reasons for this design. Your repository's branch protection rules are still adhered to, and you keep final control over whether the pull request gets created.